A sheet-music publisher runs its arrangement assistant on Managed Agents. Some sessions orchestrate a full symphony movement, while others only transpose a folk tune. The developer wants the easy jobs handled at a lighter setting and plans to slip a `role: "system"` message carrying `output_config.effort` into the conversation, a technique a colleague uses elsewhere.

That technique is per-message effort, a beta feature of the Messages API that sets a new effort level for later turns on select models. Managed Agents does not support it. On Managed Agents the effort level is chosen for a session, by overriding the agent's model settings. The publisher therefore sorts each job before it starts, then overrides the agent's model settings with a lower effort for transposition sessions and a higher one for orchestration sessions.